The web search and web fetch tools let Claude reach outside information through the Claude API. Claude issues a query or a URL, Anthropic executes the request, and the results come back with citations. Both tools are server-side, running on Anthropic infrastructure once they are declared in `tools`. They apply when Claude needs material past its training cutoff, such as news, current events or recent docs, or when it needs the content of a specific URL.